**Which logs explain a crashing MCP tunnel pod on Helm?**

*Rollout of our Claude Enterprise MCP tunnel stalled. I've seen `Init:CrashLoopBackOff` and plain `CrashLoopBackOff` on new pods. Same logs for both?*

No, they point to different containers. With `Init:Error` or `Init:CrashLoopBackOff`, read the `check` container:

```bash
kubectl -n mcp-tunnel logs <pod> -c check
```

A certificate error there means going through the causes of `tls handshake failed`. Any other error names a value, which you correct before applying the change.

With `CrashLoopBackOff`, read the previous logs of two containers:

```bash
kubectl -n mcp-tunnel logs <pod> -c tunnel-client --previous
kubectl -n mcp-tunnel logs <pod> -c mcp-proxy --previous
```

Fix the value that the error identifies, then apply the change.